A mobile game studio uses the same goal for every bug-fixing session: "fixes the reported bug". The wording is reusable, but it says nothing about which bug. The developer needs to get the player's report in front of the agent too.

In Claude Managed Agents (beta), that goal is an outcome, a task and rubric sent as a `user.define_outcome` event. Normally this event stands alone, because the agent starts on receipt and no `user.message` should accompany it. A generally worded outcome is the one exception, since it needs the bug report itself.

Order and placement both matter. Put the two events in one `initial_events` array, the list that seeds a session at creation. The `user.message` carrying the player's report comes first, and the `user.define_outcome` event comes second.